The Agent SDK is not available for PHP. What PHP does have is the official Anthropic SDK (`anthropic-ai/sdk`), which calls the Claude API directly through `Anthropic\Client` and also supports three cloud platforms. Amazon Bedrock is served by `Anthropic\Bedrock\MantleClient`, Google Vertex AI by `Anthropic\Vertex\Client`, and Microsoft Foundry by `Anthropic\Foundry\Client`. A PHP project can therefore pick any of these platforms, but it cannot plan around the Agent SDK.